**Picking a connection method for a managed MCP server**

Claude Desktop on 3P (third-party) can reach an MCP server over HTTP, over legacy SSE, or by running a local command (stdio). A fourth choice, policy-only, opens no connection and exists to set the tool policy of a plugin's server. **Streamable HTTP** in the configuration window corresponds to `http`, and **SSE (legacy)** corresponds to `sse`. The choice is recorded in the required `transport` field of the `managedMcpServers` entry.